A developer at a logistics company is building a chart that compares this year's Claude adoption with last autumn's. Her backfill script is set to loop over every day starting in October 2025, and she wants to know how far back it can usefully go.

For a Claude Enterprise organization, adoption history comes from the Claude Enterprise Analytics API, which reports organization-wide engagement, adoption, and cost data. Its data is available for dates on or after January 1, 2026. The months of 2025 are outside what the API covers, so the comparison with last autumn cannot be built from it.

She sets the first date of the backfill to January 1, 2026, and labels the chart as starting on that day. The requests go to endpoints under `https://api.anthropic.com/v1/organizations/analytics/`, using an Analytics API key with the `read:analytics` scope.